Rafael moved Claude's cloud work to his terminal, gave it several new instructions, and left for lunch. On his phone, the Claude mobile app shows the conversation frozen at the point where he pulled it down, with none of the new activity.

That is how teleporting works in Claude Code. Running `claude --teleport` gives the terminal its own copy of the cloud session. Whatever happens in that copy stays local and doesn't show up in the cloud session, either on claude.ai or in the mobile app.

To keep steering from his phone, Rafael should start Remote Control, which lets a phone or browser reach a session running on his own machine. He runs this in the local session after teleporting:

```
/remote-control
```